Priya, a backend engineer, has been meeting with several other contributors to the Model Context Protocol (MCP) about logging conventions. The group is now becoming an official interest group, and she has drafted a two-page statement of purpose in her own layout, with headings borrowed from another open source project.

That layout has to go. Every MCP working group and every MCP interest group must have a charter, and the charter must follow the official MCP group charter template. Interest groups are not exempt, although the template sections marked **(WG only)** are optional for them.

Priya's next step, provided the group is already sponsored under the "Forming a group" process, is to copy `.github/CHARTER_TEMPLATE.mdx` from the `modelcontextprotocol/modelcontextprotocol` repository into her group's charter file. She then replaces the placeholders with the material from her draft.